**`authorization_response_iss_parameter_supported`**

`authorization_response_iss_parameter_supported` is an authorization server metadata field that a connector sets to `true` for express admin setup, the flow that registers a trusted issuer from Claude in Enterprise Managed Auth (Team and Enterprise plans). It goes together with the `iss` parameter from RFC 9207. The server adds `iss` to every redirect back to Claude, and the value is the `issuer` published in the server's own metadata.